Growers using a greenhouse monitoring app ask things like "how do the tomatoes in bay four look?" A camera service can fetch a fresh PNG, but the call takes time, and every tool the developer has built so far hands back a short string immediately.

Neither limit applies in the Anthropic TypeScript SDK. `betaZodTool`, the beta helper that defines a tool whose input is described by a Zod schema, accepts an async `run` function. That function may return an array of content blocks, and an image block is one of them.

```typescript
import { betaZodTool } from "@anthropic-ai/sdk/helpers/beta/zod";
import { z } from "zod";

const cameraTool = betaZodTool({
  name: "view_bay",
  inputSchema: z.object({ bay: z.string() }),
  description: "Take a photo of a greenhouse bay",
  run: async (input) => {
    const shot = await captureBay(input.bay); // app code
    return [
      {
        type: "image",
        source: { type: "base64", data: shot.base64, media_type: "image/png" }
      }
    ];
  }
});
```

Listed in `tools` for `client.beta.messages.toolRunner()`, the tool has its result passed back to the model.